**Displaying the diff of a file edit (Python Agent SDK)**

An application built on the Claude Agent SDK for Python can show what an edit changed, hunk by hunk, from data the `Edit` tool already returns. The hunks are listed under `structuredPatch`. The old side of each one is described by the integers `oldStart` and `oldLines`, the new side by `newStart` and `newLines`, and the strings of the hunk are in `lines`.

```python
# output is the Edit tool's output dict
for hunk in output["structuredPatch"]:
    print(hunk["oldStart"], hunk["newStart"])
    print("\n".join(hunk["lines"]))
```